# Reading the Code Mode startup line in Claude Code

Code Mode is an experimental Claude Code feature, off by default, in which Claude writes JavaScript that makes several tool calls in one step. When Claude Code starts without it, the session shows `Code Mode (experimental) isn't available` near the top. The reason follows on the same line, and `/status` repeats it. After you fix the cause, start a new session.

Some reasons concern availability. `it isn't open to your account in this version` and `it isn't open to your account yet` call for an update if your version is older than v2.1.323. On v2.1.323 or later, check the network connection and start again, and try another day if the reason stays. `Anthropic has turned it off for now` has two remedies: update Claude Code, or start again later.

Other reasons point to your machine or your organization. `couldn't save your answer` is fixed by making `~/.claude.json` writable. `your organization's settings don't allow it` refers to a managed setting, so ask your administrator about it. With `it isn't offered yet to organizations under HIPAA`, you can turn off Code Mode so that the line stops appearing.

A session can also start without Code Mode and show no line about it. In that case, begin with the version:

```bash
claude --version
```

Update anything older than v2.1.323. Then confirm that `CLAUDE_CODE_EXPERIMENTAL_CODE_MODE` is `1` in your shell or user settings. Remove any `0` value from those two places and from any file passed with `--settings`.